A shell command that should launch Claude Code from a `claude-cli://` deep link can finish on Linux with no terminal window appearing. One possible cause is an unregistered link handler, which Claude Code registers once you send a prompt in an interactive `claude` session. Another is a machine that lacks a desktop environment: the URL may then have no destination to be handed to. The command affected by this limit is `xdg-open`, the usual way to open a deep link from a Linux script or alias.